**Q: `--bg and --print conflict`. Is my flag order wrong?**

No, order isn't the cause. Claude Code's command-line flags `--bg` and `--print` (short form `-p`) cannot be combined, so any `claude` command that passes both produces the error `--bg and --print conflict`. Decide which of the two flags the run needs and remove the other.

A second message involves the same flag. When Claude Code cannot determine whether `--bg` on your command line is meant as a flag or as ordinary text, it doesn't guess. It starts nothing and prints `Couldn't tell whether --bg is a flag or text here, so nothing was started`. In that case nothing was launched, so rewrite the command until the role of `--bg` is unambiguous and run it again.